Olu adapted the C# example server from the Model Context Protocol (MCP) authorization tutorial (protocol revision 2026-07-28) into a scheduling tool for a sports club. Now a load balancer on another machine has to reach it, but the server listens only on localhost and rejects other `Host` headers.

Three values change. The URL given to `app.Run` becomes the address to listen on. Entries in `allowedOrigins`, the accepted browser origins, include the scheme. Entries in `allowedHosts`, the accepted host names, have no scheme or port.

```csharp
string[] allowedOrigins = ["https://app.example.com"];
var allowedHosts = "mcp.example.com";

app.Run("http://0.0.0.0:3000");
```

The example serves plain HTTP and clients must connect over HTTPS, so the load balancer terminates TLS and keeps the original `Host` header. With a proxy on the same machine, Olu would keep listening on localhost and change only the hosts and origins.